**Q: The gateway config already ships in the repo as `gateway.yaml`, so I can go straight to applying the Claude Gateway Terraform example for Cloud Run, correct?**

No. In the anthropics/claude-code repository, `gateway.yaml` is gitignored, and what is committed is the template `gateway.yaml.example` in `examples/gateway/gcp/`. Creating and filling in the real file is a prerequisite. From the `terraform/` directory, copy the template first:

```bash
cp ../gateway.yaml.example ../gateway.yaml
```

Then replace every `REPLACE_ME` in the copy. Terraform reads `../gateway.yaml` and uses a precondition to enforce that no `REPLACE_ME` remains in it, so each of those markers has to be filled in before you apply.